A real estate listings site put its "Log in with Claude" button in the top navigation bar, where it turned blue and underlined like the neighboring menu links. The same markup looks correct on the standalone login page.

The cause is a rule in the site's own style sheet that targets `.nav a`. The Claude button for Claude Platform OAuth (beta) is an `<a>` element, so such a rule can override its styles, and the button then departs from the colors and sizes Anthropic specifies. The fix belongs in the site's rule, which should be written to skip any element with the `claude-button` class. One way to do that in CSS is:

```css
.nav a:not(.claude-button) {
  color: blue;
  text-decoration: underline;
}
```

The menu links keep their styling, and the Claude button keeps its own design inside the bar.